**WebFetch rate-limit message by Claude Code version**

The message for a rate-limited WebFetch domain safety check, the hostname lookup that runs before a page fetch, changed across Claude Code versions. Before v2.1.285, a rate-limited check was reported with the `Unable to verify` message. Before v2.1.286, the rate-limited message read:

```text
The safety check for domain example.com is temporarily rate-limited (too many domain checks from this network). Retry after about a minute; retrying sooner will fail the same way.
```

The current wording says `is rate-limited` and allows a single later attempt.